**Our self-hosted Claude Code runner can't reach Bitbucket over SSH, and I don't manage the runner. What can I do?**

*The session reported "This runner couldn't reach bitbucket.org over SSH". I'm a developer on the repo, and the runner belongs to another team.*

The fix is written in the runner's log, which contains SSH config steps to follow. If you can work on the runner, follow those steps yourself. In your situation, ask the team that manages the runner to follow them.

A Claude Code self-hosted environment may word the problem in either of these ways:

- `This runner couldn't reach bitbucket.org over SSH`
- `could not reach bitbucket.org over SSH`

Both lead to the same SSH config steps in the runner's log.